Stepping from `medium` down to `low` effort cost 13.3 points in one Anthropic research test and nothing measurable in another. The large drop was Claude Opus 5.5 on DRACO. The flat result was Claude Fable 5.2 on DeepResearch Bench II, where even `high` added 3.3 points over `low` at 3.2 times the cost. Different models ran on different benchmarks, so the cause of the gap is not established. For research workloads, the effort level has to be tested on the model going into production.